**My TypeScript types for Claude API citations cover character ranges and page ranges. We just added documents whose source type is `content`. What's the third variant?**

Citations to those custom content documents use the type `content_block_location`. Besides `type`, the object has five fields: `cited_text` (the exact text being cited), `document_index`, `document_title`, and the pair `start_block_index` and `end_block_index`, which locate the passage among the blocks you supplied. The start index counts from 0 and the end index is exclusive. On cost, `cited_text` is not counted toward output tokens.

```json
{
  "type": "content_block_location",
  "cited_text": "These are important findings.",
  "document_index": 2,
  "document_title": "Custom Content Document",
  "start_block_index": 0,
  "end_block_index": 1
}
```